**Decision guide: does NumbersGame match a bookkeeping job?**

A bookkeeper browsing the Claude plugin marketplace can compare a job with the NumbersGame listing by asking three questions. Each answer below reflects what the listing itself claims.

**1. Where are the books kept?**

Xero and QuickBooks Online are the two accounting platforms that the listing names. If a client's books are in either one, NumbersGame is presented as a way to do that bookkeeping inside Claude.

**2. Is the task among those listed?**

The listing names five tasks. For someone sorting imported bank transactions into accounts, the matching item is bank feed coding. Checking the books against another record, such as a bank statement, falls under reconciliations. Finishing the books for a month corresponds to month-end close, and examining a set of accounting records corresponds to book reviews. The fifth item, client reports, covers the reporting that a bookkeeper prepares for clients.

**3. What does the work run through?**

Two components are named. One is the NumbersGame Wizard skill, a skill being a packaged set of instructions for Claude. The other is the NumbersGame MCP servers, where MCP is the Model Context Protocol, which connects AI applications to outside tools and data.

**Applying the questions**

Take a bookkeeper with one client on Xero who needs reconciliations and another on QuickBooks Online who needs a month-end close. Both platforms and both tasks appear in the listing, which describes such work as done inside Claude through the NumbersGame MCP servers and the NumbersGame Wizard skill.